Claude needs to learn which directories it can access before it can find a file through a Model Context Protocol (MCP) server. A developer can place that information directly in the prompt, or expose it through a tool that Claude calls, such as `list_roots`. Either method is a valid way to deliver what MCP calls roots, the specific files and folders on the local machine that the server has been granted.